A developer of an invoice processing tool invents a new project name in his Terraform settings for agents on Amazon Bedrock. He expects the project and its access roles to appear on the first apply.

The Anthropic Terraform provider won't make them. For Claude Managed Agents on Amazon Bedrock (`platform = "bedrock"`), it creates neither Amazon Bedrock projects nor IAM roles, so he sets those up another way. The `workspace_id` argument names the Bedrock project and takes either `default` or an ID that starts with `proj_`. When omitted, its value is `default`.

```hcl
provider "anthropic" {
  platform       = "bedrock"
  aws_region     = "us-east-1"
  aws_account_id = "123456789012"
  workspace_id   = "proj_01AbCdEf23GhIj"
}
```

He should verify the ID himself, because the provider doesn't check that the project exists. With a nonexistent project, a run that reads or deletes a resource stops with `Cannot tell whether the resource exists`.